**Writing a runbook for risk flags: which steps need a "no going back" label?**

*It's for admins of our self-hosted Claude Managed Agents agents, who handle risk detection flags.*

Label two actions as irreversible. One is archiving a session, which you might do when cleaning up existing sessions after a fix. An archive can't be undone, and the archived session can lose its files. The other is dismissing a flag with **Dismiss session**, which is meant for flags raised by mistake and can't be undone either.

Pausing deserves its own warning. You can resume a paused agent, but the pause ends the sandboxes of all its sessions, and resuming doesn't bring them back.